A freight company's dispatch tool has to adopt a route-planning add-on for Claude from a contractor nobody on the team knows. The developer skims the main instructions, sees nothing odd and is ready to ship.

A skim is too little. The add-on is an Agent Skill, a bundle of instructions and optional code that Claude follows, and one from an untrusted or unknown source calls for extreme caution and a thorough audit before use.

The audit covers every bundled file: `SKILL.md` (the required instruction file), scripts, images and other resources. The reviewer looks for unexpected network calls, unusual file access patterns and operations that don't match the stated purpose, such as a route planner reading unrelated directories.

Adding a Skill should be handled like installing software, with special care in production systems that reach sensitive data or critical operations. Live dispatching is such an operation.